# Worked example: vetting a Linux host for sandboxed Claude Desktop SSH sessions

An administrator wants to open a Linux build machine to Claude Desktop SSH remote sessions, which run the Claude Code engine on that machine. Users have Claude Desktop 19.28495.1, and the organization's policy has a sandbox.

She starts by running `ldd --version` on the host. It reports glibc 2.28, which passes, since the minimum is glibc 2.17. A host with musl would also qualify.

Next is the stack limit. The users' version is later than 18.57950.2, and from that version on, Linux and macOS hosts need a stack limit of at least 540 KB. She confirms that the host meets it.

The sandbox takes more care. It needs two packages on Linux, `bubblewrap` and `socat`, and the same would be true if the host's managed settings had turned it on instead of the policy. With either package missing, Claude Code's sandbox can't start, and shell commands run outside it unless a setting requires the sandbox. She doesn't install them right away. On a host that doesn't allow user namespaces, or that maps users' logins to a confined SELinux user, installing both can make every sandboxed shell command fail. She checks both conditions, finds neither, and installs the packages.

Finally, she alerts the team that runs endpoint security. With Claude Desktop 19.28495.1 or later and Claude Code 2.1.345 or later, Claude Code on Linux or in WSL can write to its own `/proc/self/mem` while starting, which clears the inference credential from its environment. Some security tools report this write. A refusal by the tool doesn't keep the session from starting.